A music distributor's agent submits tracks for loudness analysis and saves each reply from Claude straight into its history list. Occasionally a saved reply holds nothing at all, and after the analysis arrives Claude asks to keep waiting and never reports it.

The agent uses async tools on the Claude Messages API, in which a slow call is answered with `status: "running"` and the outcome is sent later. A response that ends the turn during such a call can be empty, with no blocks in `content`. The API accepts an empty response in `messages` followed by the late result, but Claude might then call `wait`, the tool it uses to pause for results, and not report the result.

The loop should check `content` before storing a response and leave an empty one out of `messages`. An omitted response doesn't separate two results for one call, which need a response between them.